**Q: Aren't the SEP-1024 controls just suggestions? And can my client ask for confirmation after setup starts?**

No on both counts. SEP-1024, the Model Context Protocol (MCP) proposal created on 2025-07-22, states its security controls at the **MUST** level. They apply to MCP clients that support one-click configuration of local MCP servers, so a client offering that kind of streamlined flow falls within scope. Timing is also fixed: the controls are pre-configuration consent, meaning they come into play before the client executes any command to install or configure a local MCP server. Asking once the command is already running is too late. SEP-1024 records the design as accepted; the current MCP specification is authoritative.